**The `Workflow` call after leaving a Claude Code session**

A `Workflow` call from Claude is what continues a dynamic workflow run after you background your Claude Code session or exit Claude Code mid-run. A dynamic workflow is a JavaScript script, written by Claude, that orchestrates many subagents. Leaving the session interrupts the run, and it does not pick up again by itself. When Claude relaunches it with the `Workflow` call, Claude Code replays the run from its saved results.